**Two failure modes of `drop_block_probe.py --self-test`**

`drop_block_probe.py --self-test` is the Python wiring test for preserved thinking, the Claude API check that a replayed `thinking` block matches the conversation before it. It replays one block twice, once honestly and once after editing the first message, and either replay can fail:

- The edited replay shows no drop: the check is not running for this request.
- The honest replay shows a drop: something in the probe's path is already editing the history.

The causes are unrelated, but the response is shared. Stop before measuring anything.